# Prompt Review: Asking Claude Cowork Why Activation Moved

**Submitted draft**

```text
The last step of our activation funnel looks low this week. Break the data down and make some charts.
```

**Review comments**

*The opening anchors on one metric.* It names the step that the author happened to notice first. Beginning with "find the anomaly" lets Claude scan the entire funnel for the step that actually moved.

*"Break the data down" has no search order.* Name the segments to try, such as plan, platform and signup source. Claude then works through them in order, and the write-up points to the single segment that explains most of the move rather than presenting a grid of every cut.

*Nothing asks about causes.* The draft never mentions what shipped. Having Claude check the changelog and Linear across the same window converts a correlation into a causal hypothesis that the team can act on.

*"Some charts" sets no limit.* Asking for two charts that prove the claim holds the output to the before/after view and the segment split, which carry the argument. An open-ended request invites a dashboard dump.

**Recommended version**

Claude Academy's prompt for a metrics narrative in Claude Cowork addresses all four comments:

```text
Find the anomaly in this week's activation funnel. Segment by plan, platform, and signup source until you've isolated the driver, check it against what shipped in the same window, and write the "what happened and why" narrative with the two charts that prove it.
```

Here the "driver" is the segment behind most of the change, and the "narrative" is the written explanation that accompanies the two charts.